**Q: If Claude supplies the intelligence, what does Dust build around it? I'm curious about access control in particular.**

Dust provides the orchestration, trust and enterprise infrastructure around models like Claude. Anthropic's case study lists an LLM picker for choosing the model, a retrieval pipeline connecting more than 100 data sources, a framework for delegating work across sub-agents, and the no-code agent builder. An automatic router was described as coming soon at the time of the case study.

Access control comes from three governance features: permission-aware retrieval, role-based access and audit logs. Together they control how Dust agents operate across a company's systems and keep each agent within the data and tools that its user is cleared for.